**Who can link**, on an OAuth app's **Settings** tab in the Claude Console, decides whether extra preparation comes before deploying sign-up from your connector (beta). When it reads **Test users only**, do three things first. Put the test account's email address on the **Test users** list. Display the Claude sign-in button to test users alone, for instance by checking a cookie, or else every visitor to the login page gets a button that fails. Finally, confirm that the login page recognizes the browser as belonging to a tester.